**Q: How do I verify that Claude Code's example HIPAA settings actually took effect after rollout?**

The HIPAA settings example README in anthropics/claude-code lists four checks to run on one managed computer after you deploy, and again after every edit.

1. Confirm the settings loaded.
2. Ask Claude to run this command, which should fail:

```
curl https://example.com
```

3. Ask Claude to run this command with your Git host in place of the placeholder:

```
curl -I https://github.example.com
```

It should get an HTTP response, because that host is in `sandbox.network.allowedDomains`. This shows reach only; signing in to a private repository can still fail.

4. Confirm that your collector, the OpenTelemetry endpoint the settings export to, receives Claude Code events, and that the `prompt` attribute of `user_prompt` events reads `<REDACTED>`.